**Trusted workspace, but the added directory's MCP servers don't load**

You have trusted your workspace in Claude Code v2.1.238 or later, yet inline MCP servers from agent files in an extra directory are still skipped. Workspace trust doesn't carry over to `.claude/agents/` files located outside the workspace's repository. A directory like that, attached with `--add-dir`, requires a separate trust entry, and its inline servers load only once that entry exists.